Replacing the default HTTP client of the Anthropic Java SDK with one written from scratch follows a fixed order:

1. Swap the `anthropic-java` dependency for `anthropic-java-core`, the artifact without OkHttp.
2. Create a class of your own that implements the `HttpClient` interface.
3. Build the SDK client from that new class.

The client constructed in the last step is one of the SDK's implementation classes, either `AnthropicClientImpl` or `AnthropicClientAsyncImpl`.